**Q: Isn't Zod mandatory for the tool runner in Anthropic's TypeScript SDK? I'd rather not add it.**

Zod is optional. The beta tool runner, which runs tools when Claude calls them, also accepts tools made with `betaTool()`, which gives type-safe definitions from JSON Schema. It takes `name`, `description`, `inputSchema` and `run`. Claude's input isn't validated at runtime with this helper, so validate inside `run` if needed.

```typescript
import { betaTool } from "@anthropic-ai/sdk/helpers/beta/json-schema";

const calculateSumTool = betaTool({
  name: "calculate_sum",
  description: "Add two numbers together",
  inputSchema: {
    type: "object",
    properties: {
      a: { type: "number", description: "First number" },
      b: { type: "number", description: "Second number" }
    },
    required: ["a", "b"]
  },
  run: async (input) => {
    return String(input.a + input.b);
  }
});
```